An operator whose network policy limits port 8400 faces a choice when enabling the `cma-egress` egress gateway for self-hosted Claude Managed Agents on Kubernetes, since the server chart's new policy admits every source on that API port. Keeping the limit means your own policies must let through pods labeled `anthropic.com/role: environment` in `cma-server`, the dispatcher and sandboxes in `cma`, and your load balancer or clients. Any Prometheus scraper on port 9464 also gets allowed there, in place of `server.telemetry.prometheus.scraper.namespace`. The setting that selects this arrangement is `egressGateway.ownAPIPortPolicy: true` in `cma-server-values.yaml`.